Coaching new sales hires on using Claude for outreach emails, a mentor assumed that people who keep revising do so because they explained themselves poorly. She wanted to check that hunch before teaching it.

Anthropic's AI Fluency Index (February 2026) gives her relevant numbers. It split Claude.ai conversations by whether they showed iteration, meaning the user built on previous exchanges to refine the work. Iterative conversations had higher rates of descriptive habits, not lower ones. Users clarified their goal in 54.5% of them against 30.9% without iteration. They provided examples in 44.4% against 21.8%, and specified a format in 32.4% against 16.1%. Iteration and clear direction tended to appear in the same conversations, so the mentor can teach them together: state the email's goal, show a sample that works, name the format, and keep refining.